Mariam has inherited a Terraform configuration that sends her organization's traces to an OpenTelemetry collector. She wants to know which authentication headers go out with each delivery, and she hopes to recover the token that her predecessor set.

The `anthropic_telemetry_destination` resource of the Anthropic Terraform provider answers only the first question. Its read-only `header_names` attribute lists the names of the registered request headers, such as `authorization`. Header values are write-only and are never returned, so she cannot read the token back.

The resource has five other read-only attributes. `id` is the destination's unique ID, in the form `tdst_...`. `created_at` is the time the destination was created, and `updated_at` is the time of the last change to its configuration or state. `state` shows whether the destination receives deliveries, and `delivery_health` holds the most recent delivery results.